A member of the closed Claude Science desktop app can remain signed in and still lose their work, their custom connectors with those connectors' sign-ins, and the keys and tokens under **Settings > Credentials**. This happens after a wipe of a data directory that was set apart from the default data folder, where the sign-in tokens live. The same items are deleted by any wipe of the data directory, but the sign-in survives only when that directory is a separate one.